# Briefing: Zoom Classic Scopes With a Single API

**Where the information lives.** The GitHub repository anthropics/knowledge-work-plugins holds a partner-built Zoom plugin for Claude. Its oauth skill includes `skills/oauth/references/classic-scopes.md`, a listing of Zoom's classic OAuth scopes taken from developers.zoom.us/docs/integrations/oauth-scopes/. Every scope, meaning a named permission, is shown with a description and the APIs associated with it. Some scopes list dozens of APIs. The five below list exactly one each.

**Contact center voice calls.** The scope `contact_center_voice_call:read:admin` has the description "view voice call information". List voice call logs is the one API attached to it.

**Contacts.** The Contacts group has two scopes that share an API. With `contact:read` the described access is the current user's contacts, and with `contact:read:admin` it is all users' contacts. Search company contacts is the sole API under both, so the two entries differ in whose contacts they view.

**CRC usage.** In the Dashboard group, `dashboard_crc:read:admin` is described as "View all users' usage statistics of CRC". It is associated with Get CRC port usage.

**Team chat usage.** Also in the Dashboard group, `dashboard_im:read:admin` is described as "View all users' usage statistics of team chat messages and message types". It is associated with Get chat metrics.

**A naming point.** The prefix `contact_center_` marks scopes of the ContactCenter group, while the shorter `contact:` marks the Contacts group. The names look alike, but List voice call logs and Search company contacts come under separate groups.